A web developer configuring the cookie pop-up on his company's site leaves a single option, "strictly necessary only." The privacy policy linked in the footer says "we use analytics cookies." He asks the legal team whether the difference matters.

The policy-monitor skill in Anthropic's privacy-legal plugin (repository anthropics/claude-for-legal) uses this exact pairing as an example of a conflict. A consent management platform (CMP), the tool behind a cookie consent banner, promises specific cookie categories and purposes, so its settings are a commitment that can contradict the policy. The skill states that EU DPAs (data protection authorities) and the FTC have both enforced against CMP misconfigurations. Its remedy is to include the CMP in the sweep: record its location and last-updated date in the practice profile, then verify that the cookie purposes match the policy.